Stopwatch code surrounds every Claude call in a food-delivery dispatcher's Rust service: start a timer, await the response, write the elapsed time somewhere. The rest of the service already reports its work to a tracing backend, and the on-call engineer wants these calls to appear there too.

The Anthropic Rust SDK can emit an OpenTelemetry span, a trace record of one operation, for each request. This requires a Cargo feature whose exact name includes a version suffix, `opentelemetry-0_33`:

```bash
cargo add anthropic --features opentelemetry-0_33
```

The SDK sends the spans to the OpenTelemetry tracer provider that the application registers, so the service has to register one. The `telemetry` entry in the reference at https://docs.rs/anthropic shows the setup. The Rust SDK is in beta; minor releases before version 1.0 can include breaking changes.